**Q: If our plugin marketplace server goes down, will everyone's Claude Desktop on 3P sessions hang? And would anyone even notice the outage?**

Sessions won't hang. With an unpinned marketplace, one not fixed to a single version, a session waits up to 5 seconds for the marketplace's answer and up to 30 seconds in total, then starts with the copy it already has. After a check fails or gets no answer, or a new version doesn't install, new sessions skip that marketplace for five minutes.

A long outage becomes visible in Claude Desktop 19.28495.1 or later. Once checks have failed for a day, the **Plugins** page shows "Couldn’t update this marketplace for over a day" under the marketplace, along with the reason.